**Once it's connected, is Claude scanning my whole mailbox in the background? Could it open coworkers' files that I can't see?**

Neither happens with the Google Workspace connectors for Gmail, Google Calendar, and Google Drive. Claude accesses your data only when you explicitly ask a question or request an action that requires it, and it retrieves the minimum information needed. Claude Meetings (beta) also uses the Google Calendar connection and works differently.

As for reach, you must authenticate directly with your Google account before using the connectors, and Claude can access only that connected account's data. It mirrors your existing Google permissions and sharing settings, so anything you can't access in Google Workspace is out of Claude's reach as well.